Plan for an Owner's time if you create a new certificate authority (CA) for a Claude Enterprise MCP tunnel, because the proxy needs a server certificate from a CA that the tunnel trusts. Under "Your own CA", you need the Owner as soon as the CA exists. Under "Your own server certificate", you need the Owner between issuing the server certificate and checking it. Together you carry out the step named "Add the CA to the tunnel".